**Code review: request logging and history handling in a Python Claude client**

The change under review uses the Anthropic Python SDK:

```python
raw = client.messages.with_raw_response.create(
    model="claude-opus-5-6",
    max_tokens=1024,
    messages=messages,
)
print(raw.headers.get("request-id"))  # avoiding the "private" _request_id
message = raw.parse()
```

**The code works.** `.with_raw_response` is the SDK's route to raw headers and other response metadata, and `raw.parse()` yields the same `Message` a plain `messages.create()` call returns.

**The inline comment is mistaken.** `_request_id` only looks private. It is a public property despite the underscore. If nothing else from the headers is used, this is simpler:

```python
message = client.messages.create(
    model="claude-opus-5-6",
    max_tokens=1024,
    messages=messages,
)
print(message._request_id)
```

**Two items in the pull request description can be dropped.** The author proposes a helper that merges back-to-back `user` messages before sending. The Claude API accepts consecutive same-role messages and treats them as one turn, so the helper would duplicate that behavior.

The author also plans to add a beta header before placing a `role: "system"` message in the middle of the `messages` list. No beta header is needed for that. What matters is the model: mid-conversation system messages are allowed on supporting models, so confirm support for whichever model the service calls before relying on them.